A desktop engineer at a genomics institute spent an afternoon hunting for a registry policy key that would push the same settings to every researcher's copy of the Claude Science desktop app. There was none to find. The app doesn't read registry policy keys or a system-level managed-preferences file, so it has no native MDM (mobile device management) configuration channel on any operating system.

The supported approach is to have an MDM or endpoint tool place a config.toml file on each member's computer:

- macOS and Linux: `~/.claude-science/config.toml`
- Windows: `%USERPROFILE%\.claude-science\config.toml`

The file is per member, which is why both paths sit in the user's own folder. This applies to the standalone app, which has closed. Access ended on December 16, 2026 (January 8, 2027 for Enterprise), and Claude Science is now in Claude.